**Architecture review: "workspaces will lock each team out of the others"**

**Proposal under review.** A team building on Claude Models on Google Cloud (Anthropic managed) plans one Google Cloud project with a workspace for each customer. The plan says that a reporting service must never reach one group of resources, and it relies on a separate workspace to block it.

**Comment 1: the workspace will not block the service.** On this platform, workspaces within one project keep resources apart without limiting who can read, use, or manage them. With a workspace for each customer, the separation is only as good as the workspace ID that the application sends.

**Comment 2: move the restricted resources.** Resources that particular people or services must not reach belong in a different Google Cloud project. Budget time for setup: each project comes with its own Anthropic organization, and the account setup has to be done again in every project from step 2, where the services are enabled.

**Comment 3: the AWS comparison needs a caveat.** The plan notes that Claude Platform on AWS has finer controls through identity and access management (IAM) policies on individual workspaces. It should add that a Claude Console session on Claude Platform on AWS covers the entire organization and that some Console pages skip IAM checks.

**Requested change.** Redraw the layout with two projects, and add tests confirming that the application selects the right workspace ID for each customer request.